**Pull request description: return the workspace ID alongside each Claude call (Python SDK)**

*What changes.* Our wrapper around the Claude Messages API now records which workspace served a request. A workspace is the part of our organization that a request runs in, and Claude API responses name it in the `anthropic-workspace-id` header, sent together with `request-id` and `anthropic-organization-id`.

```python
import anthropic

client = anthropic.Anthropic()

response = client.messages.with_raw_response.create(
    model="claude-opus-5-6",
    max_tokens=1024,
    messages=[{"role": "user", "content": "Hello, Claude"}],
)
workspace_id = response.headers.get("anthropic-workspace-id")
print(f"Workspace ID: {workspace_id}")
```

*How it works.* Going through `with_raw_response` gives access to `response.headers`. The value is the ID of the workspace that the API key or access token resolved to, and it begins with `wrkspc_`. Traffic in the default workspace carries the header too, so no special case is needed for it.

*How to test.* Put a key scoped to a single workspace in `ANTHROPIC_API_KEY`. An Admin API key is the wrong credential here. A run prints a line such as `Workspace ID: wrkspc_01JwQvzr7rXLA5AGx3HKfFUJ`.

*For reviewers.* The log field is optional on purpose. The header is missing when a request fails before authentication completes, as a 401 error does, and when the credential resolves to no workspace, as on Admin API requests. Our HTTP-level logging will see both cases.

*Follow-up.* Other Claude API endpoints expose the header through the same accessors, and that includes the Claude Managed Agents APIs. A later change will read it from the session-creation response so that each stored session has its workspace noted beside it.